**Running background sessions without `ClaudeCode.app` on macOS**

*Background sessions on my Mac run from `~/.local/share/claude/ClaudeCode.app`. Can they use the installed binary, and can I just export something in `.zshrc`?*

They can, but the shell is the wrong place for this one. On macOS with the native installer, setting `CLAUDE_CODE_DISABLE_BG_STABLE_PATH` to `1` makes Claude Code run each background session's host process from the installed binary. It requires v2.1.295 or later. Put it in the `env` block of user settings, in a managed settings file, or in an MDM policy. In `~/.claude/settings.json`:

```json
{
  "env": {
    "CLAUDE_CODE_DISABLE_BG_STABLE_PATH": "1"
  }
}
```

Expect a side effect: macOS may ask again for permissions such as folder access, including after each update.